`x-access-token` is the username under which a Git host must accept the token, given as the password of HTTP Basic authentication, for its repositories to work with a self-hosted Claude Managed Agents server. Other limits apply to those repositories as well. SSH and Git LFS are unsupported. The server refuses redirects, including the one for a renamed repository. A repository URL consists of one owner and one repository name, which rules out any repository in a GitLab subgroup.